The Python SDK's beta agent, session and event calls replace a Messages API loop in Claude Managed Agents (beta), in three stages. `client.beta.agents.create()` defines the agent. `client.beta.sessions.create()` starts a session for it. Then `client.beta.sessions.events.stream()` reads events while `client.beta.sessions.events.send()` delivers the task. Here `environment` is an existing environment and `task` holds the task text.

```python
agent = client.beta.agents.create(
    name="Task Runner",
    model="claude-opus-5-6",
    tools=[{"type": "agent_toolset_20260401"}],
)

session = client.beta.sessions.create(
    agent={"type": "agent", "id": agent.id, "version": agent.version},
    environment_id=environment.id,
)

with client.beta.sessions.events.stream(session.id) as stream:
    client.beta.sessions.events.send(
        session.id,
        events=[{"type": "user.message", "content": [{"type": "text", "text": task}]}],
    )
    for event in stream:
        if event.type == "session.status_idle":
            break
```